Developers who want to leave Claude Code working through long, hands-off sessions need to steer, configure, automate and verify those sessions, and Claude Academy teaches this in the 1-hour course "Claude Code in action" (9 lessons, 1 quiz). Learning to apply Claude Code to one's own codebase is a separate subject, taught over 1.5 hours in 12 lessons and 1 quiz under the title "Claude Code 101".